A regional account manager at a packaging supplier uses Claude for much of her daily writing. She wonders whether there is an add-on that would let her look up sales material and get answers about it in the same place.

The Claude marketplace has a plugin for this kind of work called Highspot by Seismic, listed at claude.com/marketplace/plugins/highspot. Its tagline reads "Search, share content, and take action to win deals." According to the listing, the plugin lets a user do four things: search for content, get answers, see analytics, and take action with personalized guidance from Highspot by Seismic. Her need to find material and ask questions about it matches the first two of these. To get it, she opens the listing page and selects "Add to Claude," a link that opens in a new tab.